**Making a new Claude model work through the gateway**

Each time a new Claude model becomes available, an LLM gateway serving Claude Code needs its name in the routing configuration, which maps the names developers use to upstream models. After adding it, run the routing check again. If managed settings carry `ANTHROPIC_MODEL` or the default-model variables, revise them too. Until the gateway catches up, a developer who picks that model gets an error like `There's an issue with the selected model` or a `Switched to` notice.